**Starting as Claude Code champion on Monday. What do the first two weeks look like?**

The Claude Code champion kit includes a loose thirty-day playbook that you can adjust to your team. In Week 1, create the team channel, pin the Quickstart, and post two or three examples of your own with the prompts included. It is working if a few colleagues react or reply and at least one question appears in the channel.

Week 2 is for launching the weekly show-and-tell thread, answering every question in public, and sharing one custom skill or a snippet from `CLAUDE.md`, the file that holds your repository's conventions and test commands. The sign of progress that week is an example posted by somebody other than you.